A legal-research tool runs long conversations, and its developer wrote a helper that stamps a caching marker on every object it can find. Now that the app adds tools mid-chat, the helper marks both the block that adds a tool and the definition nested inside it, including tools meant to load later.

The helper needs narrowing. Under the Claude API beta `inline-tools-2026-09-15`, a tool is defined by value with a `tool_addition` block in an appended `role: "system"` message, and the full tool entry sits inside `definition`. The `cache_control` marker goes in one of two places: on the `tool_addition` block, or in the definition. It does not go in both. It also never goes on a deferred definition, meaning one that sets `defer_loading: true`. She picks a single location for the marker and has the helper check for `defer_loading: true` before writing into any definition.